**Q: What exactly do I get with the code execution tool on the Claude API? Can Claude handle files in there, or do I wire that up on my end?**

You get an Anthropic-hosted container, and it comes with file and bash sub-tools built in, so Claude can work with files and run shell commands inside it. Code execution is a server-side tool with no client-side execution: you declare it in `tools`, and none of the code runs in your application. It fits situations where Claude needs to run code in a sandbox that you don't want to manage. Don't confuse its bash sub-tool with the standalone bash tool, which is client-side and relies on your own harness (your tool-handling code) to execute commands.